One shared helper in a podcast network's reporting codebase strips four characters from the front of every organization identifier it sees. It works on Claude Enterprise activity records, yet mangles the IDs coming from settings lookups.

The helper assumes a single format, while the Compliance API uses the field name `organization_id` in two. On Activity Feed, chat, and project records the value is `org_`-prefixed. In the Effective organization settings response it is a bare UUID, the same value as `uuid` from List organizations, with nothing to strip.

The cleaner fix removes the helper. Activity Feed, chat, project, and session records carry `organization_uuid`, which equals that bare UUID. On chat and project records `organization_id` is deprecated, and `organization_uuid` is the field to use. Expect the `org_`-prefixed form when working with most other Anthropic APIs.